Andre, a bootcamp instructor on macOS, added Claude Code's install folder, `~/.local/bin`, to his PATH. The terminal inside his code editor still says `claude` isn't found. On macOS and Linux, three causes are worth checking.

The terminal may be older than the change. A window that was already open keeps its old PATH, and an editor's terminal gets its PATH from the editor, so Andre opens a new window or quits and reopens the editor.

The line may not have been saved. This command, with his own shell's file name, prints the line and its number if present:

```bash
grep -n '.local/bin' ~/.zshrc
```

If nothing appears, he reruns the commands that save and apply the PATH line.

Finally, the line may sit in another shell's file. `echo $0` shows his shell, and he repeats the PATH commands for that one.